Seeing `prompt is too long` in a Claude API error tells you that the input exceeded the context window of the requested model. The message comes with status 400 and error type `invalid_request_error`. It should not be confused with 413 Request Too Large (`request_too_large`), which is raised when the request body passes the maximum size or image data is too large. An error handler that watches only for 413 will miss context window overflows.